An architecture firm's IT developer is writing a sync job that copies two kinds of records about staff use of Claude: the organization's activity log, and transcripts of work done in cloud-hosted sessions. The first draft assumes one shared lifespan, borrowed from the firm's Claude API terms.

Both record types come through the Compliance API, and data accessible there follows its own retention model, outside the legacy zero data retention (Legacy ZDR) and HIPAA arrangements. The two types also differ from each other:

- The **Activity Feed** retains data for 6 years.
- **Remote session transcripts**, which come from Cowork in the cloud and Claude Tag, have no default retention period.

The developer gives the job separate handling for each type: a 6-year horizon for the feed, and no assumed expiry for remote transcripts, whose rules appear in Anthropic's "Retention and deletion" guidance.